The good-faith belief statement is a required part of a written copyright infringement claim sent to Anthropic about a Claude user. In it, the claimant states that they have a good-faith belief that the disputed use is not authorized by the copyright owner, its agent, or the law. It is separate from the statement of accuracy and authority, which the claimant makes under penalty of perjury.